**I'm on an older build and the merge didn't attach the duplicate's folder to my project. How do I hook it up by hand?**

Claude Desktop on third-party (3P) versions before 20.10192.0 don't add that folder during a merge. To add it yourself, open the page of your existing project and click **Add** next to **Folder**. Select the duplicate's folder under **Recent**. If the menu shows **Choose a folder** in place of **Recent**, select **Choose a folder** first. Should the menu not list the duplicate's folder, select **Choose a different folder**. The folder is in `~/Claude/Projects` by default and has the project's name, possibly with a number such as `(1)`.